**Should I prompt the agent to write our glossary into memory?**

*We're launching an agent on Claude Managed Agents, and it needs our product glossary from day one. My plan is a throwaway session that tells it to save the terms. Sensible?*

Skip the throwaway session. A memory store, the workspace-scoped collection of text files that persists across sessions, can be managed host-side from your application code through `client.beta.memory_stores.memories`. Those calls are meant for seeding a store out-of-band, for review workflows, and for correcting bad memories, and they work alongside the agent's own file-tool access inside a session. In Python:

```python
client.beta.memory_stores.memories.create(
    store.id,
    path="/glossary.md",
    content="SKU: stock keeping unit...",
)
```

Memory stores are in public beta under the `agent-memory-2026-07-22` header, which the SDK sets automatically. Never seed credentials, API keys or tokens, because memories are returned verbatim into later sessions.